How does a Skill author point Claude toward a specialized guide without pasting the guide into the main instructions? An ordinary Markdown link does it:

```markdown
For advanced form filling, see [FORMS.md](FORMS.md).
```

Quick-start guidance can sit inline above such a link, including code like this Python snippet that pulls text from the first page of a PDF:

```python
import pdfplumber

with pdfplumber.open("document.pdf") as pdf:
    text = pdf.pages[0].extract_text()
```

Both pieces belong in the body of `SKILL.md`, the main instruction file of an Agent Skill (a directory of expertise that Claude loads on demand on Claude Platform).